Registration questions in Zoom Events can belong to an event or to a ticket type, yet four endpoints share only two base OAuth scopes. Both list endpoints use `zoom_events:read:list_registration_questions`, and both update endpoints use a single update scope. Each scope is also offered with `:admin`. The update scope's spelling differs from the list scope's: the Granular OAuth Scopes reference of the partner-built Zoom plugin, in Anthropic's knowledge-work-plugins repository, writes the resource as "registraion", giving `zoom_events:update:registraion_question`.